A communications officer at a regional cycling club is deciding whether to add a marketplace plugin to Claude, and before he does, he wants to know what comes inside it. The plugin is X Content Intelligence, which works with X (Twitter) and is powered by Apify.

Its listing names two included skills. One is x-insights, which scrapes and analyzes X content for insights. The other is x-content-generator, which generates X content based on community insights and trends. Together they match the plugin's overall description: studying a community's trends and tone, then producing content to fit.

The officer can map his work onto the pair. When he wants to see what cyclists are discussing, the request belongs to x-insights. When he wants a tweet or a thread for the club's account, it belongs to x-content-generator. Both arrive together when he adds X Content Intelligence to Claude.